To make Claude spend less work on simple follow-ups, a real-estate listing tool rewrites the request-wide effort setting between turns. That workaround can invalidate all or part of the prompt cache. The tool calls the Messages API on Amazon Bedrock, not through `bedrock-runtime`.

Per-message effort is the better fit. The developer leaves the top-level `output_config.effort` alone, supplies the beta value `mid-conversation-output-config-2026-07-01`, and appends this message after everything already sent:

```json
{"role": "system", "content": [], "output_config": {"effort": "low"}}
```

Earlier content doesn't change, so the cached prefix still matches.

Model choice is narrow here. Amazon Bedrock, as distinct from Amazon Bedrock (`bedrock-runtime`), supports this beta on just three models: Claude Fable 5.1, Claude Mythos 5.1 and Claude Opus 5.5. On Amazon Bedrock, a model without support returns a 400 error reading `Extra inputs are not permitted`.